Asking Claude from inside an artifact is a beta that Anthropic's Claude changelog announced on November 30, 2026, under the title "Ask Claude from inside an artifact, now in beta." It lets a user request changes to an artifact without leaving it. The entry is filed under the Claude product, the Artifacts feature and the Individual account type. At the time of the announcement, the beta was rolling out to some Pro, Max, and Ultra accounts rather than to all of them.